A developer who wants the choice between the Messages API and Managed Agents when using Skills has three platforms to pick from. Claude Platform on AWS qualifies, as do Claude Models on Google Cloud (Anthropic managed) and the Claude API itself. No model is excluded on any of them. The feature in question is Agent Skills, which bundles instructions, metadata and optional scripts or templates that Claude draws on automatically when relevant.